**`McpOutput` (TypeScript Agent SDK)**

`McpOutput` is the TypeScript Agent SDK's type for results of MCP (Model Context Protocol) tools, whose names are dynamic and follow the pattern `mcp__<server>__<tool>`. Depending on the server, the result is a string or an array of content blocks. The exported type has a third, plain-object branch, which is only an artifact of schema generation. One case is missing from the type: the value may be `undefined` at runtime.

```typescript
type McpOutput =
 | string
 | {
      type: string;
      [k: string]: unknown;
    }[]
 | {
      [k: string]: unknown;
    };
```